The auto mode notice in Claude Code appears the first time the built-in default, rather than a flag or setting, starts one of your sessions in auto mode. Its placement depends on where you work. A terminal shows it once, at the top of the session. The VS Code extension shows it on the new-conversation screen and keeps it there until you dismiss it.